**Q: My parser assumes at most a couple of content blocks per Claude message. Will that hold once I enable web search on a stream?**

No. A streamed Messages API response with web search can contain many blocks, and each event's `index` field tells you which block it belongs to. Anthropic's example on Claude Opus 5.6 runs from index 0 through index 17. It begins this way:

- Index 0 is text written before the search: "I'll check the current weather in New York City for you."
- Index 1 is the search call, a `server_tool_use` block.
- Index 2 holds the results, a `web_search_tool_result` block.
- Index 3 is text where the answer starts.

Store blocks by `index` with no fixed upper limit. In that example, reading only index 0 would give you the opening remark and none of the answer.